A landscaping-quote platform wrote its own rules for which contractors deserve no-retention service, but Anthropic never approved them in writing. The developer asks what to check against.

Without written approval, the platform gets Anthropic's eligibility list for zero data retention (ZDR) instead. After the **Platform Zero Data Retention terms** are accepted, this Python SDK call finds the newest version. It works only on the Claude API and needs the `platform-efs-attestation-2026-11-05` beta, which the SDK sends.

```python
client = anthropic.Anthropic()

page = client.beta.user_profiles.eligibility_lists.list(
    policy="efs_edc_20261119",
    limit=1,
)
```

One exception applies. If Anthropic told the platform that its end customers apply to Anthropic directly, it follows the separate "Let end customers apply for zero data retention" process. Such a platform doesn't get the list, so a 404 error from this request is expected.